**Odd one: OneLogin provisioned our people into Claude, but now some of them can't log in. Where should I look?**

Check for an email mismatch between SSO and SCIM. With OneLogin as the identity provider for Claude, SAML (which handles single sign-on) and SCIM (which provisions the accounts) must send the same email value for a person. Compare two places in the Claude app in OneLogin: the `email` field in the Parameters tab, which should use OneLogin's Email field, and the email attribute mapping in Entitlements, which should point to that identical field. The Claude Help Center article "OneLogin SSO/SCIM email mismatch" covers login failures after provisioning. This applies where SCIM is available: Enterprise plans and eligible Console organizations.